# Worked example: configuring a Zoom bot for an owner who runs late

Suppose a Linux Meeting SDK bot must attend a high-priority meeting, and the user it represents is often late. This example applies the bot guide from the partner-built Zoom plugin in anthropics/knowledge-work-plugins.

The bot joins "on behalf of" that user with an OBF token. It obtains the token from `POST https://api.zoom.us/v2/users/{userId}/token?type=obf&ttl=7200`, authorized with a bearer access token, and reads `token` and `expire_in` from the response. That user is the owner, and the join cannot succeed until the owner arrives.

Both conditions in the scenario, a high-priority meeting and a frequently late owner, are the guide's reasons to increase `join_retry_attempts`; testing or short-lived meetings would be reasons to lower it. For `join_retry_interval_ms`, a long pre-join buffer argues for a larger value and a need for faster failure detection argues for a smaller one. The high-priority production profile uses aggressive retries:

```bash
export BOT_JOIN_RETRY_ATTEMPTS=10
export BOT_JOIN_RETRY_INTERVAL_MS=30000  # 30s
export BOT_RECONNECT_MAX_ATTEMPTS=5
export BOT_RECONNECT_BASE_DELAY_MS=1000  # 1s
```

The example function `joinMeetingWithRetry` sleeps the same interval each time the owner is missing, and only when attempts remain. Ten attempts therefore include up to nine 30-second sleeps, or 270 seconds, plus the time each attempt takes. If the owner has still not appeared after the tenth, the function returns false.

The other two profiles would give up after fewer tries. Cost-sensitive batch processing sets the four variables to 3, 120000, 2 and 5000, which allows two 2-minute sleeps. Fail-fast development and testing uses 2, 10000, 1 and 1000, which allows one 10-second sleep.